A portfolio analyst at a small fund spends her mornings switching between three chores: profiling a company someone mentioned, catching up on deals in a sector, and getting ready for a results call. She already works in Claude and wonders whether one add-on covers all three.

The S&P Global plugin, listed in the Claude Marketplace, matches that list. It offers financial data and analytics skills of three kinds: company tear sheets, industry transaction summaries, and earnings call previews. Each chore has its own skill, and the listing's example outputs are all sourced from S&P Capital IQ. She installs it through the "Add to Claude" link on the plugin's marketplace page. The listing says that more skills are coming soon, so these three are what she can count on for now.